**data-consolidate: folders with months of daily files**

The data-consolidate skill in the Claude for Manufacturing plugin reads a plant's export folder as the first step of building a joined dataset. When that folder holds months of daily files, the skill tells Claude not to read everything. Claude instead offers a choice between two options, the latest drop or a named date range, and then states which of the two was used for the run.